**Choosing an API key type for Claude Code on Amazon Bedrock**

The setting where Claude Code will run decides which Amazon Bedrock API key (a bearer token used instead of AWS credentials) to request from AWS. For production, AWS favors the key whose life is capped at 12 hours, known as a short-term key. The other type, which lets you pick your own expiration date, is the long-term key, and AWS advises limiting it to exploration. Either one is supplied through `AWS_BEARER_TOKEN_BEDROCK`.